**Q: Slides or files? How does k12-check-for-understanding pick?**

Step 5 (Output) of Anthropic's `k12-check-for-understanding` skill settles it, in the same turn that Step 4 (building the check) completes. Claude is told to read `references/output.md` in full first. Next it checks whether its artifact tool can create an artifact from a published type and, if so, looks at the type list. It takes the first case that applies. When Slides is in the type list, Claude reads `rendering/claude-artifact.md` and makes the check that way. When Slides isn't listed, or no such tool exists, Claude writes both files, the student check and the teacher guide, to `$OUTPUT_DIR`.